Reorganizing files on a Mac doesn't always mean reconnecting folders to a Claude cloud session by hand. If the Mac has macOS 14 or later, Claude Desktop can track down a connected folder after a rename or move, then put the decision to you: keep it attached to the session or not. That question is the renamed-folder prompt, answered with **Keep connected** or **Not now**. The app asks only when it can tell the folder is the same one and can display both locations in full.